# Worked example: fixed values, open maps and free text in Compliance API activities

Fields in the Claude Compliance API feed (`GET /v1/compliance/activities`) vary in how predictable their contents are. This Python function handles three cases in an activity parsed from JSON.

```python
LABELS = {"opt_in": "opted in", "opt_out": "opted out", "unspecified": "unspecified"}

def describe(a):
    kind = a.get("type")
    if kind == "platform_clearance_workspace_grant_request_set":
        return a["workspace_id"], a["grant_type"], LABELS[a["opt_decision"]]
    if kind == "platform_federated_authentication":
        token = (a.get("event_data") or {}).get("oidc_token") or {}
        claims = token.get("claims") or {}
        detail = (a.get("status") or {}).get("detail")
        return token.get("jti"), sorted(claims), detail
```

**A fixed set.** The first branch handles a workspace's clearance grant request being created or updated. It reports the workspace, the clearance grant type and the workspace's decision on the grant. `opt_decision` is `"opt_in"`, `"opt_out"` or `"unspecified"`, so three labels cover it. The same three values apply to `platform_clearance_workspace_program_request_set`.

**An open map.** The second branch handles federated authentication attempts. `event_data.oidc_token` holds details of the presented OIDC token. Its `claims` field is a map of the verified claims, with values of unspecified type, so the function lists only the claim names. Its `jti` field is the token's unique identifier, taken from the `jti` claim. Both can be missing or null.

**Free text.** `status.detail` is written for people and explains why an exchange did not succeed. Parts of it may be copied verbatim from the token's header (`kid` and `alg`, for example) or from error text. The function passes it through without parsing, and whatever displays it should treat it as caller-supplied.